To allow Code Mode in Claude Desktop where the sandbox is required, an administrator sets a boolean that first shipped on 2026-12-17 in v19.39161.1 (which also covered 19.39161.0). For non-MDM users or Bootstrap, the value belongs in the `codeSurface` object of the JSON configuration:

```json
{"codeSurface": {"codeModeWithSandboxEnabled": true}}
```

The MDM key has the same name as the JSON field, `codeModeWithSandboxEnabled`.